Course design, learning materials, and teaching practice are the three areas where educators can learn to apply the 4D AI Fluency framework, whose parts are delegation, description, discernment, and diligence. A faculty member, an instructional designer, or an education leader who wants that training can take the Claude Academy course built for those roles, titled AI Fluency for educators.